`immigration.md` is the intake template for immigration matters used with the `/client-intake` skill in the Claude for Law School Clinics plugin, from Anthropic's claude-for-legal repository. As a practice-area template, it sets out the questions to ask at intake. Its listed topics are status, entry, prior applications, country conditions, family, criminal history and timeline, seven subjects in total.